# Procurement Brief: Buying Access to Claude Fable 5

**Availability window.** Anthropic released Claude Fable 5 on June 9, 2026. Its status is "Active (legacy)", so engineers can still call it, and retirement is set for no sooner than June 9, 2027. That date is the earliest possible retirement, and the model may remain available longer.

**Channels.** Seven platforms carry the model. The model ID, the string that selects it in a request, depends on the channel:

| Channel | Model ID |
| :-- | :-- |
| Claude API | `claude-fable-5` |
| Claude Platform on AWS | `claude-fable-5` |
| Microsoft Foundry | `claude-fable-5` |
| Claude Models on Google Cloud (Google managed) | `claude-fable-5` |
| Claude Models on Google Cloud (Anthropic managed) | `claude-fable-5` |
| Amazon Bedrock | `anthropic.claude-fable-5` |
| Amazon Bedrock (bedrock-runtime) | `global.anthropic.claude-fable-5` |

**Rates per million tokens.** Input is billed at $10 and output at $50. Prompt caching has three prices of its own: writing to the 5-minute cache costs $12.50, writing to the 1-hour cache costs $20, and reading from the cache costs $1 on this model. Work submitted through the Batch API gets 50% off both input and output, which comes to $5 and $25.

**A similar product with restricted access.** Claude Mythos 5 matches Claude Fable 5 in specifications and price, so a quote for one shows the same numbers as a quote for the other. Mythos 5 is offered separately for defensive cybersecurity workflows. Only organizations verified through one of Anthropic's verification programs, such as the Cyber Verification Program, can use it.